A bookkeeper named Helen hands a long job to a backend agent through her chat window. When no final answer arrives, she needs to be told whether the agent is still busy or has stopped.

The relay-mode Project instructions recommended by the Managed Agents MCP server quickstart (`managed-agents/mcp-server-typescript` in anthropics/claude-quickstarts) cover both cases. The frontend Claude calls `wait_for_idle`, the tool that blocks on a Claude Managed Agents turn, and is told to read the returned status:

> If `wait_for_idle` returns `status: "timeout"`, tell the user it's still running and offer to keep waiting. If it returns any status other than `"idle"` or `"timeout"`, tell the user the turn stopped early and give the status.

The distinction matters because only `"idle"` means that the agent ended its turn. With these lines in her Project, Claude is directed either to offer Helen more waiting or to name the status that ended the turn.